A cost accountant suspects that some "actual" hours in the ERP are just the planned times posted automatically. He wants to know how much weight they get in a quote.

In the `quote-build` skill of Anthropic's Claude for Manufacturing plugin, rung 2 of the four-rung hours ladder is actual setup and run hours from closed production work orders for the part and operation. They must have `actuals_confidence: recorded`, and each work order is named.

Actuals that the backflush check flags `probable_standard` do not qualify, because they may be the routing standard posted under a work order number. They are shown with their `confidence_reason` and ranked below a geometry-derived estimate (rung 3) and above first principles (rung 4). Where the standard they echo belongs to a superseded routing, one written for another revision, the skill says that too.